**Worked example: one CSV from a Slack message to a Claude Managed Agents session**

A user writes "@databot what's driving Q1 revenue?" and attaches `sales.csv`. The bot is the one from the Claude Cookbook recipe of April 8, 2026, a Bolt for Python app wrapped around the data analyst agent from the `data_analyst_agent.ipynb` notebook. Its job is to answer in the thread with a narrative report.

Slack delivers the text as `<@BOTID> what's driving Q1 revenue?`. The `app_mention` handler runs `event["text"].split(">", 1)[-1].strip()`, leaving `what's driving Q1 revenue?`. It picks the thread with `event.get("thread_ts") or event["ts"]` and takes the first entry of `event.get("files")`, here `sales.csv`, as `slack_file`.

The session can mount the file once it is in the Anthropic Files API. The bot therefore downloads the bytes from the file's `url_private`, sending the header `Authorization: Bearer <bot token>`, and holds the response as `resp`. It then uploads them with the Anthropic Python SDK and describes the mount:

```python
resources = []
mime = slack_file.get("mimetype", "text/csv")
uploaded = client.beta.files.upload(
    file=(slack_file["name"], io.BytesIO(resp.content), mime)
)
mount = "/mnt/session/uploads/data.csv"
resources.append({"type": "file", "file_id": uploaded.id, "mount_path": mount})
question += f"\n\nThe data is mounted at {mount}."
```

Inside the session the file appears at `/mnt/session/uploads/data.csv`, although it was uploaded as `sales.csv`. The question now ends with "The data is mounted at /mnt/session/uploads/data.csv.", which tells the agent where to look.

With the upload done, the bot starts the agent session, streams progress to the thread and posts the finished report. If the user then replies in the thread with another question, the same session continues.